A genealogy website lets its research agent answer a customer's questions while slow archive searches run. The developer's token forecast keeps coming in low, even though the conversations are no longer than before.

The forecast misses two items that come with async tools in Claude Managed Agents (beta). With async tools, the agent makes tool calls from short scripts that it writes, and the server gives it two tools for this: one starts scripts and one waits. Both definitions count toward the input tokens of each model request, not only the first. Separately, whenever a script gives output, the agent can read it in a new model request.

The forecast should therefore add the two definitions to every request and allow for extra requests driven by script output. The `async_tools` setting is chosen at session creation and can't be changed afterward.